A sales operations lead is tired of watching her reps jump between their AI assistant and their sales engagement software all day, copying details from one window into the other. She wants to know whether the two can be joined. The Claude marketplace on claude.com lists Outreach as a plugin, with an "Add to Claude" button on its page. According to the listing, the plugin brings Outreach knowledge and actions into Claude. The listing gives three purposes for this: teams can move faster, they can combine insights across systems, and they can complete advanced revenue tasks without switching tools. The last of these is the one that speaks to her complaint about window-hopping. These benefits are the listing's own description of the Outreach plugin.